**Pull request description: catch late Security posture activities in the full-feed job**

**Summary.** Our job copies the whole Activity Feed of Anthropic's Compliance API into the SIEM (security information and event management system). This change adds the two re-reads that Security posture activities (`org_security_control_attestation_updated`) need, because they can become queryable with a `created_at` that is already in the past.

**Changes**

- Each run re-reads a fixed 4-hour look-back window.
- A daily run uses the same loop with a 15-day window.
- The parser no longer rejects field values that it doesn't know. An unfamiliar `control`, `action` or `status` value is now passed through.

```text
reread(window):            # 4 hours on every run, 15 days once a day
  query = activity_types[]=org_security_control_attestation_updated
        & created_at.gte={now - window}
        & order=asc
        & limit=5000
  cursor = null
  loop:
    if cursor is null:
      page = GET /v1/compliance/activities?{query}
    else:
      page = GET /v1/compliance/activities?{query}&after_id={cursor}
    for activity in page.data:
      if activity.id is not in stored_ids:
        store(activity)
        add activity.id to stored_ids
    if not page.has_more: break
    cursor = page.last_id
```

`created_at.gte` is computed at the start of the run, in UTC and URL-encoded, and the same query goes out on every page. The `stored_ids` check is required, since consecutive runs overlap.

**Test plan**

1. A person in the organization attests to a security control, which records their statement about that recommended setting or practice.
2. Repeat `reread` until the resulting activity has been stored.
3. Call `reread` again. It passes if the activity is not written a second time.